A `400` comes back for one Slack channel whenever an airline catering company applies its repository configuration for Claude. Someone once chose how Claude takes part in that channel, the file says nothing about it, and the job tries to blank the value.

That setting is the Claude Tag reply mode, and it can't be cleared: a request that clears a stored reply mode returns `400`. When the Claude Tag API (beta, Claude Enterprise organizations only) rejects one setting for a channel, it stores none of them, so the channel's other updates are lost too. The sync should send the reply mode only when the configuration declares one and otherwise leave it out of the request. A setting that is left out keeps its current value.